Code that saves only the text of Claude's reply, or edits the reply before resending it, can drop or alter blocks that the Messages API needs back. During tool use, `thinking` and `tool_use` blocks have to return in the form in which they arrived. The rule that covers this is to copy the response's `content` field, unmodified, into the `assistant` message appended to `messages`.